**Q:** I'm fairly new to this. My tests pass, but how can the PR Review Toolkit tell me whether they're actually good enough?

**A:** Use `pr-test-analyzer`, the agent in Anthropic's PR Review Toolkit plugin that focuses on test coverage quality and completeness. It analyzes four things: behavioral versus line coverage, critical gaps in coverage, the quality and resilience of the tests, and edge cases and error conditions. The agent is intended for use after you create a pull request, when you add new functionality, or whenever you want to verify that tests are thorough. The README gives these prompts as triggers:

```
"Check if the tests are thorough"
"Review test coverage for this PR"
"Are there any critical test gaps?"
```